**Couldn't attach**, shown with "files from this location are limited to 400MB", is an error in Claude Desktop connected to Claude for Government. It appears when the file is larger than 400 MB and sits in OneDrive or on a drive other than the computer's main one. The user fixes it by copying the file to a folder on the main drive that OneDrive doesn't sync, such as Downloads, and attaching it from there.